The Divisions endpoints of Zoom User each list a single granular OAuth scope ending in `:admin`, according to the scopes reference in the partner-built Zoom plugin for Claude (anthropics/knowledge-work-plugins). Create uses `division:write:division:admin`, get uses `division:read:division:admin`, list uses `division:read:list_divisions:admin`, update uses `division:update:division:admin` and delete uses `division:delete:division:admin`. Listing a division's members takes `division:read:member:admin`, and assigning a division takes `division:write:member:admin`.